"Should I just clear the list and start over?" The Owner of an elevator maintenance firm's claude.ai organization has uploaded a new authority file, and the value on screen differs from what the developer printed. An older entry on the same page is still in use for Claude's requests to the service log.

Clearing everything would break that access. On a Claude Enterprise MCP tunnel with your own certificates, revoking a certificate authority (CA) that is in use makes requests fail.

The developer's answer is narrower. The Owner copies the full fingerprint from the row just added, and it gets compared with the SHA-256 fingerprint of the local `ca.crt`. If they differ, the Owner revokes only that row and adds the file again with **Add certificate**. The older row is left as it is.